In alts-brief, the alternative-investments skill of Anthropic's Claude for Financial Advisors plugin, a portfolio system that runs reports but returns no holdings is treated as a limited input. Its read supplies at most the household's current value. Cash and the IPS (investment policy statement) target are therefore marked "not available" from that system, and the brief's "For the advisor" section asks the advisor to provide both.